An escape-room company runs an in-game character on Claude, and the character has several faults at once. It drifts out of its persona, confuses the puzzle notes with its instructions, and stumbles on hints that take multiple steps. The developer has been searching the web separately for each fault and piecing together the results.

One page is the better starting place. Anthropic's "Prompting best practices" covers all the prompting techniques for Claude, ranging from clarity and examples to XML structuring, role prompting, thinking, and prompt chaining. Anthropic calls it the living reference and tells developers to start there. This developer can look up role prompting for the persona, XML structuring for the mixed-up notes, and thinking or prompt chaining for the multi-step hints, then test each change against the game's success criteria. The address is https://platform.claude.com/docs/en/build-with-claude/prompt-engineering/claude-prompting-best-practices.